**A stray edit that blocks the following run**

During a round of `/claude-api hillclimb` on a Claude-powered app, a listed harness file might be altered by mistake, or on purpose at the analyzer subagent's suggestion. Either way, the following eval run does not go ahead before the user has looked over the diff and accepted it. The scaffold's runner enforces this by comparing its current harness hash with the value stored by the most recent `--approve-harness`, and on a mismatch it exits with code 2.